A Python developer maintains a customer-support bot and keeps `ANTHROPIC_API_KEY` in her shell profile. Today she is scripting the connection of a company-owned Amazon S3 bucket for Claude's safety data. She exported an admin access token, yet her requests still go out with the bot's API key.

The cause is credential precedence. When `ANTHROPIC_AUTH_TOKEN` and `ANTHROPIC_API_KEY` are both set, the Python SDK sends the API key. The `ant` CLI does the same, as do the TypeScript and C# SDKs, among others.

Admin API requests for customer-owned storage in Enterprise Frontier Safeguards (EFS, in beta) need an access token with the `org:admin` scope, from an account with the admin role. She should set the token and remove the key from that shell:

```bash
export ANTHROPIC_AUTH_TOKEN="<org:admin access token>"
unset ANTHROPIC_API_KEY
```